Adding people to an event, seating them and checking them in each have matching tool names in one Claude marketplace connector. For adding, there are `add_guests_from_contacts` and `add_party_member`. Seating is covered by `assign_guest_to_seat` and `assign_guests_to_table`, and check-in by `check_in_guest`. All five tools are part of the RSVPify connector, which runs event operations in RSVPify through Claude.